**A structured counting prompt for Claude's vision**

A structured counting prompt replaces a plain question like "How many marbles are in this image?" with two steps: identify and number each object, then verify with a different method. The Claude Academy course "Claude with Amazon Bedrock" gives this version, to be sent along with the image:

```
Analyze this image of marbles and determine the exact count using this methodology:
1. Begin by identifying each unique marble one at a time. Assign each a number as you identify it.
2. Verify your result by counting with a different method. Start from the bottom-left corner and work row by row, from left to right.
What is the exact, verified number of marbles in this image?
```